The rule behind `` `tool_result` blocks must come before other content `` governs order and does not require a late result to travel alone. In the Claude Messages API, a `user` message can hold an async tool's late result, meaning a `tool_result` sent after the call's running result (`status: "running"`), together with text or an image. The `tool_result` blocks go first and the other content follows. Consecutive `user` messages are merged, so a `user` message directly before must not put content ahead of the result either.